`hostname`, on a `ghe_configuration_updated` activity from the Compliance API endpoint `GET /v1/compliance/activities`, is the hostname of the GitHub Enterprise (GHE) instance whose configuration an admin updated. The value is immutable, so its presence does not signal that the hostname changed. It is included for context only, and it is an optional string that can be null.